When an approval needs a name, Claude asks for it and does not lift it from the account. When a record passes to a different skill, the user sees a summary while the record itself is saved, with no raw YAML dumped into the reply. Memory blocks go to the place where the plant keeps its memory. All three habits are required by `morning-plant-pulse`, the overnight reporting skill of the Claude for Manufacturing plugin.